`sandbox.workspace.storageClassName` picks the Kubernetes StorageClass for the `/workspace` volume that each Claude Managed Agents session's sandbox receives under the `cma-sandboxes` Helm chart. The setting is optional. When it is left out, the volume uses the cluster's default class, which you can identify by the `(default)` marker in the output of this command:

```sh
kubectl get storageclass
```